`BetaManagedAgents`, `beta.agents` and `beta.sessions` are names under which the Anthropic SDKs expose their bindings for Claude Managed Agents. A binding here means a class, method, namespace or field in a given language. Some languages use an equivalent namespace with their own spelling. The support is beta, and it reaches the endpoints `/v1/agents`, `/v1/sessions` and `/v1/environments` along with related resources.